A student moving from network defense into machine learning keeps hearing researchers say that hand-coding expert reasoning into a model tends to lose out. She wants the idea stated clearly and wonders whether it applies to security work.

The idea is called "the bitter lesson." Anthropic describes it as a concept in AI research: the observation that encoding human-specific reasoning into models consistently underperforms compared to giving models general capabilities and letting them find their own approaches. Jackie Bow, technical lead of Anthropic's Detection Platform Engineering team, and her colleagues have been thinking about what it means for detection and response. Their case is CLUE (Claude Looks Up Evidence), the Claude-powered platform they built to triage and investigate security alerts, where the question was how far to script Claude's investigation steps.